**My manager thinks an "AI-native SDLC" means Claude does everything and people drop out. Is that how Anthropic describes it?**

It isn't. "The path to an AI-native SDLC: where and how to start" (December 17, 2026) diagrams a division of work across the software development lifecycle. Claude drafts the intent (what to build), writes the spec, plans and then writes code, runs tests and fixes failures, reviews every PR, and diagnoses incidents. A person accepts the intent, signs off the spec, approves the plan, checks the results, approves the PR and release, and decides what to fix. Production issues feed back into planning.